At a concert-ticketing company, the engineer behind the seat-upgrade email writer spots something during a security walkthrough. The writer signs in to the Claude API with Okta tokens, and the rule that admits it checks only the audience. The merchandise team and the parking team register machine-to-machine apps on that same Okta server.

This setup is Workload Identity Federation (WIF), and its federation rule has a hole. Service apps under one Okta authorization server share one issuer, so a rule without `subject_prefix` matches all of them. Any team able to register a service app there could obtain a federated Anthropic token. Okta puts the service app's Client ID in the token's `sub` claim for `client_credentials` requests, so adding that full Client ID closes the gap:

```json
"match": {
  "subject_prefix": "0oa1b2c3d4e5f6g7h8i9",
  "audience": "https://api.anthropic.com"
}
```